On screen, the tool definitions for a wedding planning assistant look modest. But vendors nest inside events, most arguments can be omitted, many accept either a string or a number, and there are dozens of tools. Some requests to `claude-fable-5-2` stall for a long time and then fail.

What matters for structured outputs on Claude Platform is the compiled size, not the source length. Optional parameters, union types, nested objects and the number of tools interact, and the compiled result can grow out of proportion to the schemas as written. A request can clear the explicit check (256 tools with `strict: true`) and still produce something very large. Such schemas might reach the API's final limit, a compilation timeout of 180 seconds.

Reducing the schemas' complexity is the fix, and those four features are where to look. Some limits differ on Claude 5.5 and earlier models.